An interior-design app emails the designer whenever the agent is stuck waiting for a person. It works for approvals and follow-up questions, yet one fabric-price lookup sat unanswered and no email went out.

The email hangs on `session.status_idled`, a Claude Managed Agents webhook (beta). It signals that the agent awaits input, such as a new user message or approval of a tool permission. On the session's event stream the same state is spelled `session.status_idle`.

The lookup was an async tool call. Such a call can wait for your answer while the session stays `running`, so `session.status_idled` might not fire for it. The fix is to answer async tool calls as they arrive on the session's event stream, and to keep the webhook for the email about messages and approvals.